Yesterday Elena opened a pull request on bitbucket.org and switched on auto-merge. Today she has more edits on the same branch and wants them added and looked over before anything lands.

Claude Code's `/ship` command (v2.1.348 or later for Bitbucket) fits. When your own pull request is already open for the branch, `/ship` can commit and push onto it, though in some cases it doesn't commit your changes.

The order of steps matters for Elena. `/ship` commits and pushes first, and Claude's review with `/code-review` comes afterward. On bitbucket.org that push could merge before the review, so she turns off auto-merge first and then types `/ship` at the Claude Code prompt in her clone.

If the open pull request belonged to someone else, `/ship` itself wouldn't commit or push her work.